**My agent keeps revising its work on an outcome and I'd love to know why the grader isn't happy. Is that visible anywhere in Claude Managed Agents?**

Yes, read `explanation` on that outcome's entry in the session's `outcome_evaluations` array. It contains the grader's verdict text, and what it tells you depends on the verdict. For `needs_revision`, which is an intermediate verdict, it describes what is missing, so that is your case. For `satisfied` it explains why the criteria are met, and for `failed` it says why the outcome is unrecoverable.

Two things to allow for in this beta API: the text comes from the most recent evaluation, so it is not a history of earlier verdicts, and the field can be null, so your code should handle that.